**Refreshing stale Meta ad numbers in QuickDesign**

Stale-looking figures in QuickDesign's Meta report or creative grades call for a single re-sync, after which the numbers are read again. The QuickDesign skill warns against looping that re-sync: one run lasts roughly 30–90 seconds and puts heavy load on the Meta API. The re-sync is triggered by adding `--compute` to the QuickDesign CLI command that grades creatives for killing or scaling, `quickdesign meta radar`.

```bash
quickdesign meta radar --account act_X --compute --human   # re-sync first (~30-90s)
```